Suppose a team sees one Claude model beat another on cost per task in a published chart. The team should run both models on its own tasks before acting on the result. The reason is that many benchmark tasks are publicly available and might have appeared in training data, which can lift scores and shift costs unevenly across models and settings. Anthropic attaches this warning to the comparisons in "Optimizing for cost and intelligence," its cost-optimization guide for Claude Platform, which are meant as guidance to be confirmed.